**Review notes: a long `SKILL.md` for a Claude Code project**

The skill under review is a `/commit-push` skill for Claude Code. Its `SKILL.md` opens with lengthy background and leaves the essential steps for the end.

**Comment 1: the description and the body reach context separately.** A skill's description is part of the startup load. Before anyone types a prompt, Claude Code has already placed skill descriptions in the context window together with the system prompt, environment info, CLAUDE.md files (or AGENTS.md files in their place), auto memory from `MEMORY.md`, and MCP tool names. An output style or `--append-system-prompt` text can add more.

**Comment 2: descriptions after compaction depend on the version.** Compaction summarizes the conversation to fit the window. Afterward, skill descriptions are rebuilt from the current skills and reloaded, a behavior that requires Claude Code v2.1.304 or later.

**Comment 3: move the essential steps to the top.** The body of a skill that was invoked is added back after compaction, but a per-skill token limit applies. A skill too large for that cap is truncated, and the start of the file is the part that survives. With the current layout, truncation would keep the background and could cut the steps.

**Comment 4: expect competition from other skills.** A total token limit covers all invoked skill bodies. Once that budget is exceeded, the oldest invoked skills are dropped first, so this skill could be absent after compaction if it was invoked early in a session that used many others.